Giving a language model a retrieval function through tool use lets the model fetch external data on its own. That arrangement is optional, since the data can also be retrieved without the model performing the lookup and then passed to it with the query. Both setups count as retrieval augmented generation (RAG), a technique usable with Claude and other language models.